**One guide covering both server and SDK fallback**

A team that has not yet chosen between server-side and SDK-based fallback can see both options in a single place. Fallback here means passing a refused request to another model. Claude Platform's cookbook has a guide written for Claude Fable 5 that walks through recognizing a refusal and then falling back, whether that happens on the server or in the SDK. Its title is "Classifier fallback and billing for Claude Fable 5."